A museum's two-person digital team is setting up a new Mac to test a lobby display app for the TV and a headset tour. Amara installed Xcode with iPhone support only and wants to know whether that covers both projects.

It doesn't. The iOS Simulator pane in Claude Code Desktop (public beta, macOS) can show tvOS and visionOS apps, but each platform needs its own simulator runtime. An Apple TV simulator requires the tvOS simulator runtime, and an Apple Vision Pro simulator requires the visionOS simulator runtime. Amara's team needs both, and any missing runtime can be downloaded from Xcode's Components settings.

Runtimes are one of three additions to the pane's normal requirements. The Mac also needs Claude Desktop v18.35363.0 or later, and the Apple TV and Apple Vision Pro simulators themselves must exist.